**Resources in MCP servers**

A resource is the part of a Model Context Protocol (MCP) server that exposes data to clients. Its role is close to that of a GET request handler in a typical HTTP server: the client asks for a piece of information and the server hands it back. Resources fit situations where something has to be fetched, such as a list of documents or the text of one document. They are not intended for performing actions.